Two imports let a Swift file use Claude through Apple's Foundation Models framework:

```swift
import FoundationModels
import ClaudeForFoundationModels
```

Before that, the target must list `ClaudeForFoundationModels` as a dependency and the project must include the package. Either enter the repository URL in Xcode under File > Add Package Dependencies…, or put this entry in the `dependencies` array of `Package.swift`:

```swift
.package(url: "https://github.com/anthropics/ClaudeForFoundationModels.git", from: "0.1.0")
```

The package these steps install is Claude for Foundation Models, which is in beta.